**Simplest way to send Claude Code's model calls through my proxy?**

*I want my proxy to add the API credential itself. One variable, ideally.*

Set `ANTHROPIC_BASE_URL` to your proxy's address:

```bash
export ANTHROPIC_BASE_URL="http://localhost:8080"
```

Claude Code and the Agent SDK then send sampling requests, the calls that ask the model for output, to your proxy instead of directly to the Claude API. Because the proxy receives plaintext HTTP requests, it can inspect and modify them, which includes injecting credentials, and then forward them to the real API.

The limit of this simple method is its scope: it applies only to sampling API requests. The system-wide alternative is to set `HTTP_PROXY` and `HTTPS_PROXY`.